**Can we undo a retention cut by switching the setting back?**

*Someone shortened our conversation retention months ago, and older Claude Code activity vanished from the Compliance API right away. If we raise it again, is everything restored?*

Not content that has already expired. For local sessions, the ones Claude Enterprise users run on their own machines, a change to the custom conversation retention period works in two ways. First, the endpoints stop returning activity older than the current period as soon as the setting changes, which explains the immediate disappearance. Second, each captured message is stored for the period that was in effect when it was captured. Messages captured under the short period were stored for that short period, and lengthening it later does not bring back any that have expired.